**How to call the agents in PR Review Toolkit**

The agents in the PR Review Toolkit plugin activate based on what you ask for. You describe the review you want in ordinary language, and the matching agent responds. These steps use the plugin's example prompts.

**Step 1: Check your comments.** Ask:

> "Are my code comments accurate?"

This starts a documentation review. The Comment Analyzer agent verifies that the documentation is accurate by comparing it against the actual code.

**Step 2: Check your tests.** Ask:

> "Check if the tests cover all edge cases"

This triggers PR Test Analyzer, the agent that identifies gaps in test coverage. It also prioritizes the missing tests by impact.

**Step 3: Check your error handling.** Ask:

> "Review the error handling in this module"

This triggers silent failure detection. The agent responsible, Silent Failure Hunter, detects hidden error handling issues and inadequate logging.

**Step 4: Ask for everything at once.** When you want a broad pass instead of a single focus, ask:

> "Review my code before I create this PR"

This prompt starts a comprehensive quality check across all of the toolkit's review dimensions.

The first three prompts each aim at one agent in PR Review Toolkit, and the last covers the whole suite. The prompts are examples of the kind of request that activates the agents.